A recipe website's developer asks Claude to correct a typo in a page template. Claude replies with a request to swap one string for another, yet the file on disk never changes.

Nothing has failed. The text editor tool (`str_replace_based_edit_tool`) in the Claude API is a client-side tool, meaning it runs in the developer's own environment. After Claude issues a `str_replace` call in a `tool_use` block, the application performs the replacement itself and then reports what happened.

The report goes in a `user` message holding a `tool_result` block:

```json
{
  "role": "user",
  "content": [
    {
      "type": "tool_result",
      "tool_use_id": "toolu_01PqRsTuVwXyZAbCdEfGh",
      "content": "Successfully replaced text at exactly one location."
    }
  ]
}
```

The value of `tool_use_id` is copied from the `id` of the `tool_use` block in which Claude asked for the edit. The `content` field states the outcome in plain text.